To get a streamed reasoning-token estimate from a model other than Claude Opus 5.6 or Claude Sonnet 5.6, pick a `display` value that isn't `"summarized"`. On those other models, asking the Claude API for summaries rules the estimate out, while the remaining values allow it. The two 5.6 models have no such restriction. In all cases the estimate is a beta feature, delivered as `estimated_tokens` on `thinking_delta` events once the request sends the `thinking-token-count-2026-05-13` beta header.